**Can Superpowers help me make my own skills, and how would I even test one?**

It can, through a module called writing-skills. That part of the Superpowers plugin for Claude Code teaches you both to author new skills and to test them. Its approach is to take the principles of test-driven development (TDD) and apply them to documentation. TDD is the same discipline that Superpowers enforces for code, in "red-green-refactor" cycles where tests must fail before implementation. The Claude marketplace listing names the ability to author new skills as one of the plugin's composable skills, next to TDD, systematic debugging, brainstorming and subagent-driven development.